A junior lawyer asks for a rundown on a trademark dispute that her team opened two days ago. What comes back is brief, and she worries that something went wrong or that it looks too slight to show her supervisor.

Nothing went wrong. The `matter-briefing` skill in the litigation-legal plugin of Anthropic's claude-for-legal repository gives Claude explicit guidance on tone: "This is not marketing. Say what's known; flag what's not." It also says, "Don't pad."

The skill addresses her exact case. If a matter has thin history and was just opened, the briefing is short, and the skill calls that correct. The briefing draws on the matter's log row, intake narrative and event history, and a two-day-old matter has little history to report. The template's "What's changed recently" section is likewise meant to say so when history is thin.